**Q: I added one extra tool through a session override in Claude Managed Agents, and now the agent's usual tools are missing from that session. Bug?**

That's the intended behavior. Values in `agent_with_overrides`, the session-creation form that changes an agent's configuration for one session, never merge with what the agent has. Any value you supply replaces the agent's value in full, so a `tools` list with one entry gives the session exactly that one tool.

To grant an additional tool, send the complete set: all the agent's tools you want to retain plus the new one. You can read the agent with `GET /v1/agents/{id}` and build the list from there. The saved agent wasn't altered by your override, so sessions created without it still get the usual tools.